A parent organization may want a single report of Claude usage and cost that covers its child organizations. This is possible with Centralized Management, through the beta Usage and Cost Analytics API. The API key used for the report has two requirements: it must be created at the level of the parent organization, and it must carry the scope named `read:analytics`.